An instructional coach keeps a spreadsheet of the tools his district's teachers might use. Each row needs a product, a feature category and an account type, and he is unsure how to file the free AI offering his teachers keep mentioning.

Anthropic's changelog on claude.com gives the labels for Claude for Teachers. Its entry is titled "Claude for Teachers is free for verified US K-12 educators," and it is filed as follows:

- Product: Claude
- Feature: Plugins
- Account type: Individual

He can copy those three values into his row as they are. In a notes column he can add who qualifies, which is verified K-12 educators in the US, and that Claude for Teachers is free for them.